Kolin Koehl, Sr. Director of Product Management and GM of Service Hub at HubSpot, was one of nine HubSpot leaders interviewed in Anthropic's Q&A on Claude Cowork, the product that gives Claude access to local files so it can complete tasks autonomously. Asked what was most surprising about Cowork's spread inside HubSpot, Koehl answered, "How quickly it clicked for PMs." By Koehl's account, the effort began as a pilot and immediately turned into onboarding HubSpot's entire product management organization.